A data engineer named Wen is tired of a company script that runs before each edit Claude Code makes. She sets `disableAllHooks` in her personal Claude Code settings, restarts, and the script runs anyway.

The script is a hook, a command that Claude Code runs at an event such as a tool call, and her organization delivers it from the Enterprise Admin Console. On Claude Code 2.1.336 or later, the console's `hooks` apply as managed settings without asking the developer first. A developer's own `disableAllHooks` doesn't stop them.

Control runs the other way. Hooks that Wen writes in her own settings normally run alongside the console's hooks, but her administrator can stop that by setting `allowManagedHooksOnly`. Unless the administrator sets it, both Wen's hooks and the organization's hooks run.